**`stop_reason: "max_tokens"` on long Claude Sonnet 5 tasks**

`stop_reason: "max_tokens"` can accompany a truncated answer when Claude Sonnet 5 runs a long task with a tight output budget. Adaptive thinking can take a large share of `max_tokens`, the hard limit on thinking plus response text, leaving a response that is almost entirely thinking. At `high`, `xhigh` or `max` effort, the limit needs headroom for thinking and tool calls. Either raising `max_tokens` or dropping to `medium` effort resolves the truncation.